Priya maintains a small data pipeline and keeps typing the same long instruction into Claude Code every morning. She wants to save it as something she can run by name, but she doesn't know the file layout or the options.

The command-development skill is written for this need. It is one of seven skills in the plugin-dev toolkit, found in the anthropics/claude-plugins-official GitHub repository, and it gives guidance on creating Claude Code slash commands. It covers the file format, YAML frontmatter fields, dynamic arguments (`$ARGUMENTS`, `$1`, `$2`), file references with `@`, bash execution, and command organization and namespacing. For plugin authors it adds plugin-specific features such as `${CLAUDE_PLUGIN_ROOT}`, integration with agents, skills and hooks, and validation patterns and error handling. Priya would start with the file format and arguments topics.